All paid plans include chat, Claude Cowork, and Claude Code, Anthropic said on June 30, 2026. No particular paid tier was singled out; the statement covered every paid plan. It appeared in the changelog entry introducing the beta of Claude Desktop for Linux, the app that offers those three on Ubuntu and Debian instead of a browser tab or the terminal.